It can take up to 24 hours for a finished memory import to show up for someone on Claude's legacy memory experience, the older version of memory from chats. After the exported text is submitted with "Add to memory", the key information is saved as separate memory edits. Legacy Enterprise plans can't currently import, and for others the experimental feature doesn't always succeed. Checking the individual edits is done by clicking "Manage edits".